**Q: Dropping a few cache keep-alive requests out of hundreds can't matter much on Claude Fable 5.2, can it?**

A few were enough to show up in the bill. A keep-alive is a `max_tokens: 0` request that holds the 5-minute prompt cache open. In Anthropic's Claude Fable 5.2 test, the client waited 30 seconds for each one and did not retry. It gave up on 3 of 886, all in the runs with 45-minute pauses. Each time, the cache expired and the next keep-alive request wrote the prefix again.

Two sessions were affected. Without them, the keep-alive mean for 45-minute pauses was $0.65 USD per 5-issue session. With them it rose to $0.73, which is $0.20 more than the 1-hour cache.